**HTTP 403 from Create Plugin**

A Claude Enterprise administrator who uploads a Plugin with `POST /v1/organizations/plugins` may get HTTP status 403 back. Among the errors specific to this Plugins API endpoint, the one that carries 403 has the code `sandbox_egress_restricted`. Because any method can also return general HTTP errors, check `error.details.error_code` in the body to confirm that this is the error at hand. Organizations on Claude Platform (Claude Console), and organizations with HIPAA readiness enabled, cannot use the Plugins API.